Diego, an account manager, asks Claude on his work laptop to email a client a meeting summary. Claude can read his Outlook messages, yet it has nothing to send mail with. He opens the connector settings and sees the sending tool marked as blocked by his organization.

That is how Claude Desktop on 3P treats a tool of the remote Microsoft 365 connector that an administrator has blocked. The `m365` entry in `managedMcpServers`, part of the managed configuration on his device, contains a policy like this:

```json
"toolPolicy": {
  "outlook_send_mail": "blocked"
}
```

Claude Desktop removes a blocked tool from Claude's session, and connector settings label it as blocked by your organization. A revoked write scope in Microsoft Entra looks different: the write tool still appears, and calls to it fail. If Diego needs to send mail through Claude, his administrator can deploy the entry without that block to his device.